When an application's data must be handled under HIPAA or under zero data retention (ZDR), eligibility decides whether a Claude Platform feature can carry that data. Uploading a file once and citing its `file_id` in later requests does not meet either requirement. That pattern runs through `/v1/files`, the Files API endpoint, which is marked "Not eligible" for HIPAA and "Not eligible" for ZDR. The feature's stable status and its availability on every Claude model do not change either entry.